Kenji works in customer support engineering and has a customer's bug written up in a general Slack channel. If the fix happens there, the team that owns the code won't notice it. If he moves the conversation himself, the people following the original thread lose track.

Forking the thread with Claude Tag's `!fork` command handles both sides. The code owners see the work as it happens in their own channel, and the original thread gets a link to follow. Kenji puts the fix prompt in the fork:

```text
@Claude !fork #data-platform in acme/data-pipeline, reproduce the bug described in the linked thread, fix it, and open a draft PR. Done means CI is green and the PR links back here.
```

This works only when both channels are public and both Kenji and Claude are in the target channel. The fix itself requires a code connection such as GitHub.